A platform administrator oversees a dozen internal Model Context Protocol (MCP) servers whose tools ask employees questions through forms. One team wants to add suggested answers, and he worries that every existing form must now be rewritten.

No rewrite is needed. These forms use elicitation, through which an MCP tool requests information on demand. Under SEP-1034 (created 2025-07-22, Final), the `default` field in elicitation primitive schemas is optional, which maintains full backward compatibility. Forms without it keep working unchanged.

When reviewing the team's changes, he should check that each default value matches its schema's type:

```typescript
seats: { type: "integer", default: 5 },      // matches
label: { type: "string", default: "Ops" }    // matches
```

A value such as `default: "5"` on the integer field would break that rule. The current MCP specification and its changelog cover any changes made after the proposal was finalized.